**Self-hosting the sandbox and data retention**

Running the sandbox on your own host does not by itself change how session data is retained in Claude Managed Agents (beta). Each session holds state, and its transcript remains until you remove it. The product, with memory stores in self-hosted sandboxes included, is listed as not eligible for zero data retention (ZDR). A single carve-out exists for self-hosted Managed Agents, and it applies only under Legacy ZDR.